A database administrator is asked whether every trace of a customer's records could be wiped almost immediately after the contract ends. He points out that copies sit in backups and logs. The lawyer who asked needs contract language that reflects this.

The dpa-review skill, found in the privacy-legal plugin of Anthropic's claude-for-legal repository, makes the same point in its processor-side review of a customer's Data Processing Agreement. It notes that deletion on a very short timeline is impossible for the processor because of backup and log retention. The skill tells Claude to do two things. It applies the team's playbook position on deletion on termination, taken from the plugin's config CLAUDE.md. It also documents a backup rotation carveout, an exception to the deletion clause for data held in rotating backups.